**Troubleshooting: When You Are Stuck and Unsure How Claude Can Help**

Each entry below pairs a common sticking point with a Claude task or a Claude Academy tutorial that addresses it.

**Symptom: You get the right answer from a formula but have no intuition for it.**
Ask Claude for an empty scatter plot. Claude builds it right in the conversation, and you put the points on it yourself. Drag them to new positions and watch what happens to the fit. Claude Academy calls this task "Apply a formula as you learn it."

**Symptom: You know a concept but have not worked out how to teach it.**
Talk the lesson through while Claude sketches beside you. The visual streams in during the exchange, as part of the back-and-forth. Treat it first as a thinking tool for your preparation; if you take it further, it can serve as a teaching tool. The task is titled "Bring your whiteboard lesson to life."

**Symptom: You have a pile of user feedback and cannot tell what matters.**
Have Claude look across the feedback for recurring themes and pain points. The aim is to separate the meaningful patterns from the noise. Look for "Analyze patterns in user feedback."

**Symptom: You do not know which Claude model to use.**
Claude Academy has a tutorial named "Choosing a Claude model for knowledge workers." Allow 7 minutes for it.

**Symptom: You work in financial services and want an overview for your field.**
Claude Academy lists "Claude for financial services overview," a 4-minute tutorial.